**A migration agent that goes silent**

An engineer runs a Claude agent that moves a company's blog posts into a new content system. The agent calls tools (functions that the application runs for it) step after step without writing anything for the person watching. Editors can't tell how far along the job is, and they keep asking whether it has stalled.

Claude Platform supports a two-part pattern for this. First, the application counts the silent tool-calling steps, meaning steps where Claude calls tools but says nothing to the user. Second, it sends a turn-scoped system message, an instruction scoped to one turn, that asks Claude for an update. The count tells the application that the agent has been quiet, and the message requests the progress report.

Anthropic shows the pattern in "Reminding a quiet agent to send progress updates": https://platform.claude.com/docs/en/build-with-claude/thinking/examples/reminding-a-quiet-agent-to-send-progress-updates.